**PostToolUse**

PostToolUse is the Claude Code hook event that executes after a tool completes. The plugin-dev hook-development skill says to use it to react to results, provide feedback or log. The skill describes its output behavior in three parts. With exit code 0, stdout is shown in the transcript. With exit code 2, stderr is fed back to Claude. A `systemMessage` from the hook is included in context.